# Troubleshooting: Appearance Options in the Claude App

**"I can't find an Appearance page in Settings."**
You may be using the older Settings layout. The Claude app keeps options such as theme and fonts under Settings > Appearance, but the older layout places them under Settings > General. Open General and look for them there.

**"I don't know how to reach Settings on Claude for iOS."**
With the refreshed look on Claude for iOS, start by opening the side menu. Tap the gear, or your initials or photo, and Settings opens. From there, tap "Appearance" to get to the appearance options.

**"On iOS, I want Claude's replies in a different font."**
In the refreshed look on Claude for iOS, open Settings, tap "Appearance," and then tap "Response font," the setting for the font of Claude's responses. Two fonts are available: "Anthropic Sans" and "Anthropic Serif."

**"My iOS Settings screen has no Appearance entry."**
The response font can still be changed. If you don't see Appearance, look for "Response font" on the main Settings list and tap it there.

**"I can't find a way to turn the sidebar off for good."**
Nothing is missing from your account. The Claude app does not currently let you disable the sidebar completely. To get it out of the way, click the button at the top left of the sidebar, which is used for both closing and opening it.